# Questions engineers ask before adopting user profiles on Claude Platform

**What does a user profile change?**
It lets Anthropic tell one end customer's Claude API traffic from your own and from your other customers'. If Anthropic takes a safety enforcement action such as a restriction or a ban, the action can apply to that customer's user profile, not to your entire organization.

**Do we have to tell Anthropic who the customer is?**
No. A user profile can be created and used with no identifying information about the end customer.

**Is an Admin API key required?**
It isn't. To create and manage user profiles, use an access token for the organization that serves your end customers. The token needs the `workspace:developer` scope, and the credential needs the developer role or higher. Workload Identity Federation is one source of such a token.

**Do the services that call the Messages API need that same token?**
No. Sending a user profile's `uprof_` ID works with any credential from the same organization that can call the Messages API.

**We run several workspaces. Does each need its own user profiles?**
User profiles are organization-wide, so an ID works on requests through any workspace in the organization, and you shouldn't create a user profile for a workspace. The one exception is a workspace with a different user profile attached, and you can neither replace nor remove that attachment.

**Is any data off limits?**
Protected health information (PHI) is. The user profiles API isn't a HIPAA-eligible service, so PHI must stay out of a user profile.